**I'm setting up a program Anthropic approved us for. Do I have to attach it to each Claude Console workspace by hand, or does it just show up?**

That depends on the program. In the Claude Console, Anthropic issues a program to the organization as a whole, and the program then applies at the level of workspaces. Some programs need no manual assignment: the Cyber Verification Program, for example, applies automatically to every workspace that meets its requirements. Other programs need workspaces assigned to them before they take effect. To find out which type yours is, sign in as an organization Admin and look at the program card under Organization settings > Programs.